**A friend told me the Blender connector for Claude was made by Blender's own developers. True? And what would I use it for?**

Your friend is correct. According to Anthropic's Claude changelog, the Blender connector was built by the Blender developers. It gives you a natural-language way into two things: Blender's Python API and Blender's documentation. In other words, once Claude is connected to Blender, you can approach the API and the docs in ordinary language. It was announced as one of Claude's new connectors for creative tools, alongside others for products such as Autodesk Fusion and SketchUp.